**How to lay out the top of Page 1 with the initiating-coverage report template**

These steps follow the "Equity Research Initiation Report Template" in the initiating-coverage skill of Anthropic's `anthropics/financial-services` repository. Bracketed items are placeholders to fill in.

**1. Place the rating box in the top left corner.** It has six lines. The price carries its date, and Market Cap and Enterprise Value are stated in billions of dollars.

```
Rating:             [OUTPERFORM / NEUTRAL / UNDERWEIGHT / etc.]
Price ([Date]):     $[XX.XX]
Target Price:       $[XX.XX]
52-Week Range:      $[XX.XX] - $[XX.XX]
Market Cap:         $[XX.X]B
Enterprise Value:   $[XX.X]B
```

**2. Add the research analysts block, also at top left.** Each analyst gets a name, credentials such as Ph.D., CFA or M.D., an email address and a phone number.

```
[Name], [Credentials (Ph.D., CFA, M.D., etc.)]
[Email] | [Phone]
```

**3. Put Figure 1 at top right.** It is a line chart of the stock price over 12-24 months with a benchmark comparison. Every chart must carry a figure number and a source line.

```
Figure 1 - [Company Name] Stock Price Performance
[Line chart showing stock price over 12-24 months with benchmark comparison]
Source: Company data, [Firm Name] estimates.
```

**4. Begin the main content with the gray header bar.** It states the rating and then the words "RECOMMENDATION / COMPANY UPDATE".

```
[OUTPERFORM / NEUTRAL / etc.] RECOMMENDATION / COMPANY UPDATE
```

The rest of the page holds 3-4 detailed bullets and, at the bottom, a financial and valuation metrics table. The repository states that its agents draft work product for review by a qualified professional and do not make investment recommendations, so a drafted rating is staged for human sign-off.